Materia AI is a company that Thomson Reuters acquired, an acquisition described as recent in Anthropic's case study on Thomson Reuters' use of Claude. The case study said the deal would help drive Thomson Reuters' planned innovations by bringing agentic AI to CoCounsel, its AI platform, for Tax, Audit, and Accounting customers.